Diego, a quality analyst at an insurance software vendor, is looking into why a test of his team's agent behaved oddly. He knows which Claude Managed Agents session and which thread were involved, and he wants a list of what happened in that thread so he can go through it.

The Claude API's beta sessions API provides List Session Thread Events for this purpose. It is a GET request to the thread's path followed by `/events`:

```
GET /v1/sessions/{session_id}/threads/{thread_id}/events
```

Diego substitutes the session's ID for `{session_id}` and the thread's ID for `{thread_id}`. The API also has a neighboring endpoint, Stream Session Thread Events, whose path ends in `/stream` instead. Since Diego wants the thread's events as a list, the `/events` ending is the one his request needs.